**Someone in a meeting said "EFS", "HIPAA readiness" and "Legacy ZDR" in one breath. Are those related, and how do I tell what each applies to?**

They belong together: they are the three data handling arrangements that Anthropic offers for the Claude API. Spelled out, they are legacy zero data retention (Legacy ZDR), HIPAA readiness, and Enterprise Frontier Safeguards (EFS ZDR), which is in beta.

To see what each one applies to, check Anthropic's feature eligibility table, which lists the API features that each arrangement covers. Retention outside the three arrangements follows Anthropic's standard policies. Those are published on privacy.claude.com as the commercial data retention policy and the consumer data retention policy.